**Q: Self-hosted GitLab, adding it to Claude Tag. Where does our hostname go?**

Put it under **Allowed websites**, on the **Advanced** tab of the **Connect GitLab** form. One way to reach that form is **Organization settings > Claude Tag**: under **Claude's access**, select the **Claude's connectors** tab, click **Add**, then search for **GitLab** and select it. Adding a connector takes the **Owner** role or the **Claude Tag Admin** permission in your Claude organization. The token for Claude's GitLab account goes in **Claude’s personal access token** before you click **Connect**.

One condition applies: your self-managed instance must be reachable from the public internet. In an Anthropic-hosted environment, an instance on a private network without a public address can't be connected.